**Q: My understanding is that a Zoom App can use the user APIs wherever it runs, but the meeting APIs depend on the surface. Correct?**

Correct. According to the Zoom Apps SDK reference in the partner-built Zoom plugin (Anthropic's knowledge-work-plugins repository), User APIs are available in all eight running contexts, which are the surfaces of the Zoom client where an app can be loaded. Meeting APIs fall into three groups:

- They are fully available in `inMeeting`, `inWebinar` and `inCollaborate`.
- They are limited in `inImmersive` and `inCamera`, the two contexts where the app has taken over video rendering.
- They are unavailable in `inMainClient`, `inPhone` and `inChat`.

An app in the Team Chat sidebar or on the Zoom Phone surface therefore has User APIs but no Meeting APIs.